**Q: I keep my agents in two folders. Can plugin.json for a Claude Code plugin list both, and how should the paths be written?**

Both folders can be listed, because custom component paths in the `plugin.json` manifest support arrays for multiple locations. The plugin-structure skill in Anthropic's anthropics/claude-plugins-official repository shows this form:

```json
{
  "name": "plugin-name",
  "agents": ["./agents", "./specialized-agents"]
}
```

Three rules from the skill govern how each path is written. A path must be relative to the plugin root, it must start with `./`, and it cannot be an absolute path. An entry written as `specialized-agents` without the leading `./` breaks the second rule.